**`Couldn't resume that session.` and `This session can only continue on Amazon Bedrock.`**

These two errors appear in Claude Desktop SSH remote sessions when a saved session selected with `/resume` fails to resume. `Couldn't resume that session.` calls for a check of the conditions for resuming. `This session can only continue on Amazon Bedrock.` calls for confirming that the device, the host, and the session file still meet those conditions. Its details read `Claude Code wasn't started, because this session can only continue on Amazon Bedrock.`